The Zoom plugin, kept under `partner-built/zoom-plugin` in Anthropic's knowledge-work-plugins repository on GitHub, is a Claude plugin for planning, building and debugging Zoom integrations. Its video-sdk skill carries a reference file, `environment-variables.md`, titled "Zoom Video SDK Environment Variables". The file tabulates the standard `.env` keys for a Zoom Video SDK app and gives three details for each key: whether it is required, what it is used for and where its value is found.